# Questions about the charts in Claude Code analytics

These answers apply to the Claude Code analytics dashboard on Claude for Teams and Claude for Enterprise once contribution metrics, a public beta feature, are enabled.

**Which charts appear?**
There are three: **Total PRs per user**, **PRs with Claude Code** and **Leaderboard**.

**How is Total PRs per user calculated?**
It takes the number of pull requests (PRs) merged per day and divides by daily active users.

**What does the PRs with Claude Code chart compare?**
For each day, it shows merged PRs with Claude Code in comparison with **All PRs**.

**Does the Leaderboard rank people by their Claude Code PRs?**
No. It picks the top 10 users by their **All PRs** count. Alongside that, it gives the percentage of each user's PRs that were made with Claude Code.

**Can a chart count code instead of PRs?**
Yes. Choose the **Lines of code** view on either the **PRs with Claude Code** chart or the **Leaderboard** chart, and it counts lines of code in place of PRs.

**Does the LOC with Claude Code summary figure include every line?**
It does not. That metric sums the lines of code (LOC) in merged PRs that were written with Claude Code assistance, and only "effective lines" qualify. A line is effective when it has more than 3 characters after normalization, so a line left with 3 characters or fewer is not counted.